Cursor, the AI coding platform, dates from the end of 2022, when its team began working on it. Co-founder Michael Truell described the founding idea in a conversation with Anthropic: "We started working on Cursor at the end of 2022, and the premise was that eventually all of software was going to flow through models." He recalled the team as very scrappy at that time.